**Q: My understanding is that Binti's AI tools went over well with agency leaders, supervisors and even the families. Is that what's been reported?**

Yes, that matches Anthropic's case study on Binti, the child welfare technology company. CEO Felicia Curcuru said leadership teams are focused on reducing burnout and retaining skilled social workers, so adoption of the Claude-powered tools happens quickly once they see the time saved and hear staff appreciation. Supervisors noted that "AI-assisted reports are consistently more thorough and accurate than what we typically see." Curcuru also said families are often very open to AI helping with paperwork, because they want social workers' full attention and welcome technology that helps reduce delays.